**Q: Rerunning Claude Enterprise MCP tunnel setup on Helm: uninstall first, or not?**

Uninstall in just one case. Check the history:

```bash
helm history mcp-tunnel -n mcp-tunnel
```

- **Only a failed revision 1 appears:** the first install failed. Run `helm uninstall mcp-tunnel -n mcp-tunnel`, which keeps the `mcp-tunnel` Secret, and install the chart again.
- **An upgrade failed:** keep the release and repeat the same `helm upgrade`.
- **Anything else:** keep the release and apply the change. If you use your own certificate authority (CA), put `--set setup.force=true` after `-f values.yaml` so that setup runs.

Swap in your install name if it isn't `mcp-tunnel`. Setup doesn't run at all if you supply your own server certificate. Research preview tunnels in claude.ai need release 3.0.0 or later.